Text with fewer than 10,000 characters can still be too long for a Claude Tag Bundle, because the limit is 10,000 bytes of UTF-8. A `400` also results from a string that isn't empty yet shows nothing, such as only spaces. Hidden content is refused as well: control characters, directional formatting characters, and runs of invisible characters are examples. These checks cover `instructions` on Update Bundle in the beta Claude Tag API for Claude Enterprise organizations.